**Q: What is Claude meant to produce before any code when it follows the frontend-design skill?**

A short design plan. The frontend-design skill in anthropics/claude-plugins-official tells Claude to work in two passes, and the first is to brainstorm a plan from the client's brief in the form of a compact token system with four parts:

- **Color:** the core base palette, given as 4–6 named hex values.
- **Type:** the typefaces and their roles.
- **Layout:** a layout concept, with one-sentence prose descriptions and ASCII wireframes used to ideate and compare, plus alignment guidance such as left aligned, center aligned or justified.
- **Principles:** high-level guidance on what makes this page unique.

The plan is then reviewed against the brief before building starts.